A university research lab created a new Anthropic workspace this week, and its computing coordinator wonders whether an existing login rule already covers it, since nobody added the workspace to that rule.

The answer is in `applies_to_all_workspaces`, a Boolean on each item of the `anthropic_federation_rules` data source in the Anthropic Terraform provider (public beta). When it is true, the federation rule is enabled for every workspace in the organization, including workspaces created after the rule. In that case `workspace_ids`, the rule's list of workspace IDs, is ignored at exchange time, even though the list may still be non-empty. A short list there therefore does not narrow such a rule.

```hcl
data "anthropic_federation_rules" "all" {}

output "org_wide_rules" {
  value = [for r in data.anthropic_federation_rules.all.items :
    r.name if r.applies_to_all_workspaces]
}
```